Within seconds of a platform removing a customer's eligibility mark for Enterprise Frontier Safeguards (EFS), one field on the retrieved user profile usually goes empty: `null`, or `None` in Python and Rust, `nil` in Ruby, `Optional.empty()` in Java. When it hasn't emptied after 10 minutes, some features might still be in effect, which is a reason to contact the Anthropic account team. The field to read on Claude Platform is `programs.efs`, spelled `Programs.Efs` in C# and Go.